**Q: So we've got a busy support chat, a normal coding assistant, and one gnarly overnight refactoring agent, all on Claude Sonnet 5. One effort setting for everything, or should they differ?**

Give each its own level through `output_config.effort`, the Messages API field that controls token spending. On Claude Sonnet 5, the support chat fits `low`, which serves high-volume or latency-sensitive chat and non-coding work. The coding assistant fits `high`, the default on the Claude API and Claude Code, suited to complex reasoning, coding and agentic tasks where quality matters more than speed or cost. The refactoring agent is a candidate for `xhigh`, meant for the hardest coding and agentic tasks. Keep `max` for tasks that require the absolute highest capability with no constraints on token spending.